**The visual-token limit usually sets the resized dimensions**

The visual-token limit, a cap on `ceil(width / 28) * ceil(height / 28)`, is the constraint that determines the final size of most oversized photos and screenshots in the Claude API. The long-edge limit decides less often. On the standard tier, which covers every model outside Claude 4.7 and later, a 1920x1080 screenshot ends up at 1456x819, costing 52 × 30 = 1560 tokens. Stretching the long side to the 1568 px maximum would predict 1568x882, which is wrong. Compute the target size against both limits.